**Specialization as a reason to use multiple agents**

Specialization is one of the cases for multiple agents named in Anthropic's article "Building multi-agent systems: When and how to use them," published January 23, 2026. Instead of giving a single agent access to dozens of tools, a team builds specialized agents whose focused toolsets match their responsibilities, which Anthropic says can improve reliability. The article describes three kinds: tool set specialization, system prompt specialization and domain expertise specialization.